A teammate who lacks the owner role can still place a credential in a Claude Code agent proxy profile if an organization owner hands them a one-time provisioning link. The Compliance API's activity list (GET `/v1/compliance/activities`) follows this flow with five types. Creating the link is `ccr_agent_proxy_provisioning_link_generated`, the teammate's submission is `ccr_agent_proxy_provisioning_link_submitted`, and the owner enabling the credential is `ccr_agent_proxy_provisioning_link_enabled`. Revoking an unfilled link appears as `ccr_agent_proxy_provisioning_link_revoked`, while rejecting a submitted credential appears as `ccr_agent_proxy_provisioning_credential_rejected`.